To replace the early part of a Claude API conversation with a summary in Python while retaining the last two exchanges, send only the early messages for summarization. Swap the history only when `stop_reason` is `"compaction"`, putting the returned content in an `assistant` message ahead of the retained ones:

```python
KEEP_TURNS = 2
split = -2 * KEEP_TURNS
older, recent = history[:split], history[split:]
summary = client.beta.messages.create(
    model="claude-opus-5-6",
    max_tokens=16000,
    system=SYSTEM,  # the conversation's system prompt
    betas=["compact-2026-09-04"],
    messages=older,
    compaction={"type": "summarize"},
)
if summary.stop_reason == "compaction":
    history = [{"role": "assistant", "content": summary.content}, *recent]
```

This beta technique is keep-tail compaction.